**Answers that don't talk about the lookup**

Dmitri manages a gift-advice widget for a toy retailer. He wants replies that read like plain advice, since shoppers never see the product descriptions fetched behind the scenes and a phrase like "according to the results" would puzzle them.

The Claude Cookbook's Pinecone tutorial on retrieval-augmented generation (RAG, where retrieved text is handed to Claude to answer from) handles this with one sentence. Published February 18, 2024 and written in Python for claude-2.1, its answer prompt closes with:

```text
Do not reference the search results in your answer.
```

That instruction follows the retrieved results and the user's question. In the tutorial's sample run, a parent asked what gifts would get their daughter more interested in science. The answer from claude-2.1 recommended age-appropriate science kits, such as a beginner chemistry set, magnet set or crystal growing kit, without mentioning the retrieved results.